# Questions and answers: finding the right Claude compliance activity type

Each answer names activity types returned by `GET /v1/compliance/activities` in the Claude API's Compliance API.

**Does the feed show when Anthropic staff access customer data?**
Yes. `anthropic_access` records an Anthropic employee accessing customer data under a permitted access reason.

**An admin API key was deactivated. Which type reports that?**
Look for `admin_api_key_updated`, which covers renaming, activating and deactivating an admin API key. Creation and deletion are `admin_api_key_created` and `admin_api_key_deleted`. A separate type, `api_key_created`, is logged when a new API key is created.

**A member says their personal Claude conversations have not arrived in the organization. Where can the migration be followed?**
`account_migration_started` marks the point at which the personal account's data, including conversations, projects and files, begins moving into the organization. `account_migration_completed` confirms that the data is now part of the organization, and `account_migration_failed` means the migration did not complete.

**What is `account_deleted`?**
It records an account deletion that the user initiated through self-service.

**What does `abuse_decision_received` mean?**
An external anti-abuse service reported a consequential decision about an attempt to sign in or sign up.

**Are mobile and watch sign-ins visible?**
Two types cover particular cases. `anonymous_mobile_login_attempted` records that anonymous mobile login was attempted. `apple_watch_login_succeeded` records that a user's Apple Watch was signed in to Claude by way of the Claude app on that user's iPhone.